**Three symptoms of placeholder mistakes in pptxgenjs**

A 1" × 1" picture, a text box stranded at 0,0, and a slide on the blank layout are each explained in the pptx skill from `anthropics/skills`. The tiny picture appears because `addImage({ placeholder })` borrows only x and y, leaving `w`/`h` for the script to supply; filling by name alone works just for `title`, `body` and `chart` placeholders. The other two come from typos that raise no error, in `placeholder` and `masterName` respectively. Both names are used in fill-by-name: `addSlide({ masterName, sectionTitle })`, followed by `addText("…", { placeholder: "title" })` without position, size or color.